**Q: I've got an `MCP::Server` instance in Ruby. What are the lines that make it listen over stdio?**

Two lines do it. In the Model Context Protocol (MCP) Ruby SDK, you wrap the server in the stdio transport, which communicates over standard input and output, and then open that transport:

```ruby
transport = MCP::Server::Transports::StdioTransport.new(server)
transport.open
```

Here `server` is the object that you created earlier with `MCP::Server.new`, and it is the argument to `MCP::Server::Transports::StdioTransport.new`. Calling `transport.open` is what runs it. In the example weather server, these are the last two lines of `weather.rb`, and running `bundle exec ruby weather.rb` starts a server that listens for messages from MCP hosts such as Claude for Desktop.